Pruning in the model × effort cost walk is calibrated deferral, not deletion. The walk, an eval-driven search over Claude model tiers and effort levels, sets cells aside based on how their projected cost compares with c*, the cost of the incumbent passing cell. A pruned cell is only deferred: if the cost projections recalibrate, it is re-admitted to the search.